Moving funds, issuing refunds and modifying the account are three things that no tool can do in the connector linking Claude to Pine Labs, according to its Claude marketplace listing. The tools for payments, settlements, subscriptions and reporting are described as read-only, meaning their job is to fetch and explain data. The connector with these limits is Pine Labs Payments Assistant.